For the third time, Felipe's review results in Claude Code pointed at a URL written straight into the code. Each time he ran `/code-review`, the command that checks a change in a clean context and reports problems, he asked for the fix. In a later session the same mistake turned up again.

When the reviewer flags one issue a few times, it can be worth writing a rule for it in CLAUDE.md, the file that Claude reads at the start of every session. Felipe could add a line such as:

```
Don't write URLs directly into the code.
```

Because Claude Code reads CLAUDE.md whenever a session begins, the instruction is in front of Claude before it writes anything, and Felipe doesn't have to type it into each new conversation.